Scheduled tasks for Claude Code cloud sessions were improved in version 2.1.314, which came out on October 30, 2026. Runs that took place in Anthropic's cloud began loading the plugins enabled on the user's claude.ai account. The improvement concerned runs in Anthropic's cloud specifically, and the plugins in question were those turned on at the account level on claude.ai.